When the VM workspace bundle for Claude Desktop on third-party (3P) can't be downloaded, or arrives but fails verification, the app reports it in two parts. The lower part is the specific download error, with openings such as "Request error", "Download failed", "Checksum mismatch", "Claude's workspace download could not be unpacked on this computer", or "Claude's workspace download was not the expected file". Above that error sits one of two messages: **Failed to start Claude's workspace** or **Couldn't download Claude's workspace**.